A screenshot packed with detail, a view of a web application, or a dense technical image is interpreted substantially more accurately by Claude Fable 5 than by Claude Opus 4.8. The gain in vision often comes with a lower output token count. Images with defects are addressed differently: for noise, blur, or a flipped orientation, Claude Fable 5 has been trained to reach for bash and crop tools.